"Delete the credential" is advice to decline in one situation while rolling back self-hosted Claude Managed Agents. Compare the credential in the error against the records that you saved from the API before starting. If it is among them, neither it nor its vault gets removed. The records in question cover the active credentials for workload authorization grants, the beta feature that obtains OAuth access tokens per agent, which have the type `wag`.